**How is the PHP Bedrock client constructed?**

*Is it a plain `new`, or some factory? I can't find the class name for Claude on AWS.*

The Anthropic PHP SDK builds its Amazon Bedrock client with a static method, `Anthropic\Bedrock\Client::fromEnvironment()`. After importing the `Anthropic\Bedrock` namespace, a request to Claude Opus 4.6 on the US regional endpoint reads:

```php
<?php

use Anthropic\Bedrock;

$client = Bedrock\Client::fromEnvironment();

$message = $client->messages->create(
    maxTokens: 256,
    messages: [
        ['role' => 'user', 'content' => 'Hello, world']
    ],
    model: 'us.anthropic.claude-opus-4-6-v1',
);
```

`create` takes named arguments, with `maxTokens` in camel case. The request must go to an AWS region that `us.` covers, such as `us-west-2`. Pin the SDK version too: the latest release sends API version `2026-10-21`, which can return a 400 error from models numbered 4.6 or lower on Bedrock.